`read:compliance_org_settings` is a retired Compliance API scope. Before June 30, 2026, the effective organization settings endpoint (`GET /v1/compliance/organizations/{org_uuid}/settings`) required it as a separate scope. It can no longer be selected or granted when a key is created, and a key that carries nothing but this scope now gets 403 Forbidden. The replacement is a new Compliance Access Key created with `read:compliance_org_data`.